The public API of a dog-grooming scheduler is described in OpenAPI, and its developer would like Claude to fill the existing "appointment" object from owners' text messages. One property looks like this:

```json
"groomer": {"type": "string", "nullable": true}
```

Claude structured outputs can use that definition as a raw JSON schema, meaning plain JSON passed in `output_config.format` so that the response follows it. It needs an edit first. `nullable` belongs to OpenAPI and is not a JSON Schema keyword, so it has to go, along with any other keyword that isn't part of JSON Schema:

```json
"groomer": {"type": "string"}
```

Two more checks belong in the same pass. Each object needs `additionalProperties` set to `false`, and unsupported features must be removed, since the Claude API returns a 400 error for them.